**Finding the scan result for a new Plugin version**

A sample upload of a Plugin version comes back with `status` set to `completed`, `assessment` set to `warn`, and `reason` set to `credential_exposure`. These three values sit together in one object of the Create Plugin Version response (`POST /v1/organizations/plugins/{plugin_id}/versions`), named `content_scan`. Client code should handle null in that field, which is what an unscanned version returns. The endpoint is part of the Plugins API: Claude Enterprise organizations can use it, while Claude Platform (Claude Console) organizations and organizations with HIPAA readiness enabled cannot.